Setting up an HTTP client for a new Zoom integration, a freelance programmer needs to fill in one configuration value: the address that every request starts with. He has a list of paths for staffing forecasts and schedules but no host to put in front of them.

The Workforce Management reference in the Zoom plugin, part of Anthropic's knowledge-work-plugins repository, gives the base URL of the Zoom Workforce Management API as `https://api.zoom.us/v2`. Every endpoint that the reference lists has a path beginning with `/workforce-management/`, whether it concerns forecasts, imports, organizational groups, reports or schedules.

He stores the base URL once and appends each path to it. The call that lists forecasts, `GET /workforce-management/forecasts`, becomes:

```
GET https://api.zoom.us/v2/workforce-management/forecasts
```